# On-Call Handoff: The Support Assistant That Runs on Claude Fable 5.1

**What you are inheriting.** The assistant calls Claude Fable 5.1, which Anthropic released on September 1, 2026. Its lifecycle status reads "Active (legacy)", so it remains available. Retirement is set for not sooner than September 1, 2027. A failure this week should not be blamed on retirement.

**First check after a deployment change: the model ID.** We reach the model through more than one platform, and the identifier depends on the route.

| Route | ID to send |
| :-- | :-- |
| Amazon Bedrock | `anthropic.claude-fable-5-1` |
| Amazon Bedrock (bedrock-runtime) | `global.anthropic.claude-fable-5-1` |
| Claude API | `claude-fable-5-1` |
| Claude Platform on AWS | `claude-fable-5-1` |
| Microsoft Foundry | `claude-fable-5-1` |
| Claude Models on Google Cloud (Google managed) | `claude-fable-5-1` |
| Claude Models on Google Cloud (Anthropic managed) | `claude-fable-5-1` |

The easy mistake is to assume that every AWS route takes a prefix. Claude Platform on AWS uses the bare ID, exactly as the Claude API does. Only the two Amazon Bedrock entries are prefixed, and their prefixes differ from each other.

**Second check: error or refusal?** A request can be declined by a classifier even when the ID and the platform are correct. Claude Platform covers this case under refusals and fallback, the way to handle a classifier refusal and retry the request on another Claude model. When a ticket says that the assistant declined to answer, look at our refusal handling and at the model that we retry on before touching the platform configuration.

**What to note in the log.** Record the route, the exact ID string that was sent, and whether the request was retried on a different Claude model.